The `clearance` skill in the ip-legal plugin of Anthropic's claude-for-legal repository treats its first-pass trademark triage memos as internal research. Quoting outputs to customers, counterparties or the press is on its list of things it does not do. Privilege is conditional: the output is privileged if the work-product header that Claude places at the top of the memo applies.